The Jitter connector for Claude requires an account with Jitter, the motion design platform. To connect, the user signs in with OAuth and approves access to their files. That approval includes write access, which Claude needs in order to create and edit designs. On the scope of that access, the connector's Claude marketplace listing says: "Claude only acts on files in your account."